Diego writes a recipe-planning app for a catering firm, backed by a Model Context Protocol (MCP) server that exposes each recipe as a resource. His app notices when a recipe is added to the collection, but it keeps showing old quantities after a chef edits an existing one.

He has opted in to only one of two similar notifications in MCP 2026-07-28. Both depend on what the client asks for in `subscriptions/listen`:

| Method | Meaning | Opt-in field |
|---|---|---|
| `notifications/resources/list_changed` | The list of readable resources changed | `resourcesListChanged` |
| `notifications/resources/updated` | A particular resource changed and may need to be read again | `resourceSubscriptions` |

Diego set `resourcesListChanged`, which concerns the list as a whole. To hear about edits to a given recipe, he also names that recipe's resource in `resourceSubscriptions`. The server then sends `notifications/resources/updated` with a `uri` that identifies what changed, and his app rereads it.